**Is there a way to trade speed for cost when Claude Code talks to Amazon Bedrock?**

Amazon Bedrock service tiers do that: they let you trade off cost against latency. Claude Code picks a tier from the `ANTHROPIC_BEDROCK_SERVICE_TIER` environment variable, which takes `default`, `flex`, or `priority`.

Bash or Zsh:

```bash
export ANTHROPIC_BEDROCK_SERVICE_TIER=priority
```

PowerShell:

```powershell
$env:ANTHROPIC_BEDROCK_SERVICE_TIER = "priority"
```

Which tiers you can use varies by model and region, so a given tier may not be available for your combination. The variable applies to Bedrock Invoke API requests only; it does nothing for requests to the Mantle endpoint or through a Claude apps gateway.